**Q: Since Zocks integrates with other systems, can't `/pre-meeting` read CRM or planning data through Zocks and credit it to those systems?**

No. According to the `/pre-meeting` skill in the Claude for Financial Advisors plugin, the tools in the Zocks MCP (its connector) expose only Zocks's own meeting data, not the systems that Zocks integrates with. The skill therefore tells Claude never to attribute a fact to a CRM or planning source that the Zocks MCP itself didn't return. Anything sourced from the meeting-intelligence tool, for which Zocks is the skill's example, is cited to the meeting by date, along with the meeting ID if the tool returns one.